**Q: One team of ours is on Claude Enterprise and another uses the Claude Console. Is the admin credential the same for both?**

It differs, and the deciding factor is where each organization is managed. For the organization managed in the Claude Console (`platform.claude.com`), you have two options: a Console Admin API key, or a token with the `org:admin` scope. Both of those reach across the whole organization. For the organization managed in Claude Enterprise (`claude.ai`), you use an Enterprise Admin API key, and its reach is whatever its scopes allow. In practice, your Console automation picks between a key and a token, while your Enterprise automation holds an Enterprise Admin API key whose scopes cover the job.